**Keeping a support bot on your own help center**

A bike-parts retailer runs a support chatbot that reads links customers paste in. Some customers paste competitors' pages, and the developer wants the bot to read only the shop's own site and help center.

The web fetch tool, which lets Claude retrieve webpages and PDFs, has two domain parameters for this. `allowed_domains` names the only domains Claude may fetch from, and `blocked_domains` names domains it must never fetch from. The two cannot be combined, so the retailer chooses the allow list. In a Messages API request, the parameter goes in the tool definition:

```json
{
  "type": "web_fetch_20250910",
  "name": "web_fetch",
  "allowed_domains": ["example.com", "docs.example.com"]
}
```

If the team later moves the bot to Claude Managed Agents, the same two fields belong on the `web_fetch` entry of the agent toolset.